A beekeeping-supplies shop runs an agent that drafts seasonal stocking plans with a few helper agents. The developer wants it to consult another model partway through a plan and is about to append that model to the helper list.

That is the wrong spot. Claude Managed Agents (beta) calls this role an advisor, a model the agent consults mid-turn. On the `multiagent_20261001` type it has its own member in the `multiagent` block, beside `workflows` and `subagents`:

```python
multiagent={
    "type": "multiagent_20261001",
    "workflows": {"type": "enabled"},
    "subagents": {"type": "enabled", "predefined_agents": [...]},
    "advisor": {"type": "enabled", "model": ...},
}
```

This block goes to `client.beta.agents.create` in the Python SDK. A `{"type": "advisor"}` entry never belongs in `subagents.predefined_agents`, the roster, on this type. The member has to be written out, because an agent created without `advisor` has it disabled. Advisor models are not available on Amazon Bedrock.